**I have an API token in an environment variable and another in a file. How do I keep commands in the Claude Code sandbox from seeing them?**

Look at `sandbox.credentials`, the Claude Code setting that denies or masks credential files and variables for sandboxed commands. The sandbox is the feature that isolates Bash commands on macOS, Linux and WSL2. Two sub-keys match your two cases:

- `sandbox.credentials.envVars` denies or masks an environment variable for sandboxed commands.
- `sandbox.credentials.files` blocks or masks reads of a credential file inside the sandbox.

The parent key and both of these sub-keys can go in any settings file: user (`~/.claude/settings.json`), project (`.claude/settings.json`), local (`.claude/settings.local.json`) or managed.